The **Resources** tab sits in the Inspector side panel of the Console session viewer for Claude Managed Agents, which Developers and Admins can open. It shows the session's mounted files, repos, and memory stores together with per-session memory changes. It also covers the files in `/mnt/session/outputs` and the skills under `/workspace/skills`.